**Three preparation tasks for moving Claude Desktop to Claude Enterprise**

Some security controls from a cloud provider setup stop applying in Claude Enterprise, so admins put replacements in place before changing the Claude Desktop configuration. If the plan is to move everyone, users should also save the designs and slide decks they need as exported files ahead of that change. The third task concerns folders: an organization that restricts them with a list reviews that list first, because it limits which folders migrate. The key that holds the list is `allowedWorkspaceFolders`.